**What is Claude Tag, and do I need to install something on my laptop to use it?**

Claude Tag is Claude working inside your Slack workspace, and you have nothing to install or configure as a user. Every interaction follows one pattern: you mention `@Claude` with a task, Claude works on it in that thread, and the result is posted in the same thread. For example:

```text
@Claude learn what you can about my role from this workspace, then tell me three tasks you could take off my plate this week.
```

If `@Claude` is in your channel, you can start right away. The one exception is when an admin has restricted who can invoke Claude, which may leave you out.